**Questions and answers: "Providers" in Anthropic's Consumer Terms of Service (update effective April 15, 2024)**

*Who counted as a "Provider" after the update?*

"Providers" is a defined term in Anthropic's Consumer Terms of Service. In the revision that took effect on April 15, 2024, Anthropic updated the definition so that it included four groups: its affiliates, its licensors, its distributors, and its service providers.

*Did anything else about Providers change?*

Yes. Alongside the new definition, Anthropic clarified that Providers are intended third-party beneficiaries of specified disclaimers and limitations of liability. In general contract language, a third-party beneficiary is someone who is not a party to an agreement but is meant to benefit from some of its provisions.

*Did that status cover every provision in the terms?*

The clarification was stated more narrowly than that. It referred to "specified" disclaimers and limitations of liability, and it named no other kinds of provision.

*Which disclaimers and limitations were the specified ones?*

The Claude Help Center announcement did not list them. It presented itself as a summary of key changes, and Anthropic encouraged users to read the updated Terms of Service in full. A reader who wants the exact provisions has to consult the full text.

*Were distributors and licensors among the intended beneficiaries?*

They were, because both groups fell within the updated definition of Providers, together with affiliates and service providers.